The Claude for Manufacturing artifact style guide, `shared/artifact-style.md`, names one constraint that it says shapes everything: Microsoft 365 (M365) is read-only by default. According to the guide, write access is something an admin has to opt in to, and Teams has no write path at all. It concludes that no skill in the plugin may assume it can post a message or write a file back into M365.